**Q: We've run an MCP server in production that leans on Sampling for its model calls. A colleague says that's going away. What replaces it, and how long do we have?**

Your colleague is right. SEP-2577 deprecated Sampling in revision `2026-07-28` of the Model Context Protocol (MCP) specification. The migration path is to integrate directly with LLM provider APIs, so your server would call a provider's API itself instead of relying on Sampling.

On timing, the earliest removal is the first revision released on or after 2027-07-28. Until it is removed, Sampling stays part of the specification. As an existing implementation, yours SHOULD migrate before that earliest removal, even though the Core Maintainers decide the actual removal during release preparation and may do it later. New implementations SHOULD NOT adopt Sampling.